The call coach skill is a Claude skill that Anthropic's business development team uses on discovery calls. It evaluates Gong transcripts against the team's discovery call playbook and builds a scorecard for each call. As John Albert described it on August 7, 2026, the feedback includes the top three things done well, the top three areas to improve, an explicit pass or fail score on the team's criteria, and a single highest-leverage thing to practice next.